**Do I have to provision a container before using a Skill?**

*New to Agent Skills. The `container` parameter makes me think I need to create one first and pass its ID. Which call does that?*

Your first Messages API request does it. Send `container` with a `skills` list and no `id`, include the code execution tool that Skills require, and the request creates the container. The response's `container` object then reports the container's `id` and its `expires_at` timestamp. In the Python SDK:

```python
client = anthropic.Anthropic()

response = client.messages.create(
    model="claude-opus-5-6",
    max_tokens=4096,
    container={
        "skills": [{"type": "anthropic", "skill_id": "xlsx", "version": "latest"}]
    },
    messages=[{"role": "user", "content": "Build an inventory tracking sheet"}],
    tools=[{"type": "code_execution_20250825", "name": "code_execution"}],
)
print(response.container.id)
```

Later requests can reuse that container by passing the ID as `"id"` in their own `container` object.